**Left-out response: a progress update in the message**

With async tools on the Claude Messages API, a progress update is a late result that the application sends for a call that is still running. If the last `user` message holds one, Claude's response was left out of `messages`, and a new running or final result arrives, replace the block. The replacement has the output of both results and the `status` of the new one. Without the merge, the update's output is lost. Wording such as "so far" can stay, because the API tells Claude a late result's `status`.